**Bare mode and `CLAUDE_CODE_OAUTH_TOKEN`**

Bare mode, which Claude Code enters when you pass `--bare`, does not read the `CLAUDE_CODE_OAUTH_TOKEN` environment variable. The one-year token generated by `claude setup-token` therefore can't authenticate a bare mode run. A script that uses `--bare` should authenticate with `ANTHROPIC_API_KEY`, set to a Claude Console key, or with an `apiKeyHelper`, a script whose output supplies the credential.